**Checking that the database connection is live, then asking questions**

The founder of a small subscription-coffee business has had a contractor hook her sales database up to Claude Code. She doesn't write SQL, and she isn't sure the hookup works or how she is supposed to use it.

The contractor added DBHub, a Model Context Protocol (MCP) server that connects Claude to a relational database, under the name `db` and with a read-only database user. To confirm that the server starts, she types this at the Claude Code prompt:

```text
/mcp
```

A checkmark on the `db` row means it is running. From there she asks in ordinary language:

```text
What's our total revenue this month?
```

```text
Show me the schema for the orders table
```

She can also try "Find customers who haven't made a purchase in 90 days." The read-only user keeps these queries from changing any data.